**What `forced_tool_choice_supported` affects in practice**

`forced_tool_choice_supported` records, in a model's `models.settings` entry, whether that model accepts a request forcing it to call one tool. Its reach is narrow, because a self-hosted Claude Managed Agents server sends that kind of request for a single purpose: to run a `web_search` or `web_fetch` call. When the field is `false`, the server never forces a tool on the model, and that includes those two tools.